**Q: We ship the Zoom Meeting SDK on both web and iOS. Since it's the same SDK, I figure one combined upgrade plan covers both. Is that how the Zoom plugin's workflow handles it?**

No. The SDK Upgrade Workflow in the partner-built Zoom plugin (anthropics/knowledge-work-plugins) uses that very pair as its example of what to keep apart: Meeting SDK Web and Meeting SDK iOS must be treated separately.

The workflow calls each combination of product and platform a "lane". Its first step is to confirm the exact lane before collecting any releases, and its instruction is "Do not mix lanes". A shared product name doesn't put two platforms in the same lane, so your web integration and your iOS integration are two lanes, each handled on its own.